**Repository permission rules and cloud threads in Claude Code Projects**

Permission rules that you commit in a repository's `.claude/settings.json` aren't read by the cloud threads of a Claude Code project, so don't count on them there. Cloud threads are the cloud sessions Claude starts for tasks in Projects, currently a public beta. You'll also notice that these threads make most of their tool calls with no prompt. Two things take the place of the repository's rules: the approvals you give, and auto mode, which project threads run in whenever it's available.